How many Security posture attestation changes in a short time count as unusual? The answer depends on your organization, so set the threshold and window from the activity you see in your SIEM (security information and event management system). Anthropic's sample uses 10 changes in a sliding hour purely for illustration. It keeps `user_actor` activities from the Compliance API Activity Feed, groups them per organization and user, and counts distinct `id` values:

```sql
type == "org_security_control_attestation_updated"
AND actor.type == "user_actor"
| group by organization_uuid, actor.user_id over a sliding 1 hour of created_at
| where count(distinct id) >= 10
```